**Respond automatically in Claude Tag**

**Respond automatically** is the default option of a channel's **How Claude participates** setting. Under it, Claude Tag reads the top-level messages and thread replies in a channel it belongs to, whether or not anyone tagged it, though it can stop reading the channel. For each message, Claude decides what to do from three inputs: the channel's recent messages, the channel's memory, and any instructions that an admin has set or a channel member has asked it to remember.